Matryoshka embeddings are vectors that contain coarse-to-fine representations together in a single vector. Voyage AI generates them from its models that support multiple output dimensions. One example is `voyage-code-4`, a model for code retrieval and agentic coding whose vectors are 1024-dimensional floating-point numbers by default. To shorten such a vector, retain the leading subset of its dimensions, say the first 256, and normalize what remains.